A hardware-store chain's product Q&A kiosk vendor uses `claude-haiku-5-5` for quick answers and `claude-opus-4-8` for project plans. Before stores start paying for their own usage, the vendor checks whether either model must be replaced. Both work with Linked billing, the Claude API beta feature that charges usage to a customer's own Claude organization.

The supported models are:

- **Haiku:** `claude-haiku-4-5-20251001`, `claude-haiku-5-5`
- **Sonnet:** `claude-sonnet-4-6`, `claude-sonnet-5`, `claude-sonnet-5-5`, `claude-sonnet-5-6`
- **Opus:** `claude-opus-4-5-20251101`, `claude-opus-4-6`, `claude-opus-4-7`, `claude-opus-4-8`, `claude-opus-5`, `claude-opus-5-5`, `claude-opus-5-6`
- **Mythos:** `claude-mythos-preview`, `claude-mythos-5`, `claude-mythos-5-1`, `claude-mythos-5-2`
- **Fable:** `claude-fable-5`, `claude-fable-5-1`, `claude-fable-5-2`

The kiosk's model choices can stay as they are. Its requests that send `billing_policy` need the beta header `user-profiles-billing-2026-10-01`.